Consultant Mei-Ling supports two clients who both want new versions of the Claude app to arrive later. A charity manages its settings through the admin console. A game studio pushes a single device profile to its Macs and has nothing else.

Both need Claude Desktop's `staggered` release channel, set in different places. For the charity, she opens **Organization settings** in the admin console, goes to the **Telemetry & updates** page, and sets the **Release channel**. If a charity device also had a mobile device management (MDM) profile setting only app-behavior keys, `releaseChannel` would go in that profile instead.

The studio has no bootstrap server and no admin console, and its MDM profile sets the inference provider. There, `releaseChannel` goes with the rest of that configuration. The key has no effect on Linux or on Microsoft Store installs.